Five of the seventeen Zoom Billing endpoints can be found with an `:admin` scope as well as `:master`; the other twelve are master-only. All five are reads: account plan information (`billing:read:plan_information`), plan usage (`billing:read:plan_usage`), billing information (`billing:read:billing_information`), the invoice list (`billing:read:list_invoices`) and invoice details (`billing:read:invoice_details`). That split between admin-capable and master-only endpoints comes from the Billing table in `granular-scopes.md`, the OAuth reference of the Zoom plugin in Anthropic's knowledge-work-plugins repository.